Diego named a tool `proc2` months ago and suspects that its name and vague description confuse the agent. No colleague has time to review his tool definitions.

In the Claude Cookbook "Tool evaluation" notebook (September 10, 2025; Python with `claude-sonnet-4-6`), the agent that uses the tools also reviews them. The system prompt requires constructive comments inside `<feedback>` tags, covering:

- whether tool names are clear and descriptive;
- whether input parameters are well documented, and whether it is clear which are required and which are optional;
- whether descriptions accurately say what the tool does;
- errors during use, such as a tool failing to execute or returning too many tokens.

The prompt also demands specific, actionable suggestions, each with an explanation of why it would help. Diego runs his tasks, reads the `feedback` value saved for each one, and rewrites his definitions from those comments.